**Our lead capped us at twice today's cost per task. Do I go back to her for each paid option?**

*I'm about to measure hedged requests on our Claude API service.*

No. Once a cost limit per task exists for Claude API latency work, the question is settled. For each paid option, such as hedged requests or fast mode, you report its price and say whether it fits inside the limit.

Had she set no limit, the default would be no extra cost. In either case an option that exceeds the limit stays in the report, described with its price and labeled "above your cost limit". When that limit is only the default and nobody actually chose it, the label should say so.